**IT says our Rust app must reach Claude via an internal gateway using tokens from the company login. Do I have to drop the SDK for that?**

The Anthropic Rust SDK (in beta) supports this setup. Start from `ClientBuilder::from_env()`, set the gateway address with `.base_url()`, and give `.credentials()` an async function that fetches an access token and returns it as `anthropic::credentials::AccessToken`. Below, `oauth` is an `oauth2` crate client and `http` is a `reqwest` client with redirects disabled, both created beforehand:

```rust
let client = ClientBuilder::from_env()
    .base_url("https://gateway.example.com")
    .credentials(async move || {
        let request = oauth.exchange_client_credentials();
        let token = request.request_async(&http).await?;
        let access_token = AccessToken::new(token.access_token().secret());
        anyhow::Ok(match token.expires_in() {
            Some(lifetime) => access_token.expires_in(lifetime),
            None => access_token,
        })
    })
    .build()?;
```